Adding a count of lead forms to a count of page views mixes two different things, yet an ad export can place both under the single header `Results`, one campaign per row. A `Result type` column, where it exists, is the thing to check. Where it is missing, the counts are left unsummed and described to the owner as not comparable across campaigns. Anthropic's Small Business plugin lists this as a trap in real exports, in the instructions its ad-manager skill gives Claude.